Silent Failure Hunter is the error-handling agent of the PR Review Toolkit, a plugin in the Claude plugin marketplace. It detects hidden error handling issues and logging that is inadequate. An example prompt for silent failure detection is "Review the error handling in this module".